Fabric swatches in a textile supplier's catalog already have public links, and the team hoped to hand those links to Claude for color and pattern descriptions. Their access to Claude, however, is through Claude Models on Google Cloud (Google managed).

Vision, Claude's image input, is stable on that platform but takes only base64 image sources. Neither a URL source nor a `file_id` from the Files API is available. The team's code has to download each swatch, base64-encode it and embed it in an `image` content block:

```python
{"type": "image",
 "source": {"type": "base64", "media_type": "image/png", "data": swatch_data}}
```

Here `swatch_data` is the encoded string. Because the bytes travel inside the request, a second condition matters: the request size limit on the Google-managed platform is lower than the Claude API's. A request packed with swatches that fits on the Claude API may need splitting.